Choosing a Claude model that has no constant in the Anthropic Java SDK might suggest passing a `JsonValue`, the SDK's raw JSON type, to the `model` builder method. On a Messages request that route ends in an `AnthropicInvalidDataException`, since the SDK reads `model` before sending. Looking for a builder won't help either, because enum-like classes have no builder and no `toBuilder()`. The class involved, `com.anthropic.models.messages.Model`, gives two supported options: a constant such as `Model.CLAUDE_OPUS_5_6` where one exists, and its `of()` method for a value without one.